A graduate student runs an analysis in a Claude Code cloud session, and the work depends on a download. The session's network settings block the site that hosts it. He wants to know whether the task is stuck.

Claude Code 2.1.346 improved cloud sessions for this case. When network settings block a site, Claude can now do one of two things. It can use an allowed official source for the same thing, or it can ask the user to allow the site.

If the file he needs is available from an official source that his network settings already allow, Claude can get it there. Claude may instead ask him to allow the blocked site, and he decides whether to do so.